**Capability uplift and encoded preference: two kinds of Agent Skills compared**

When Anthropic updated skill-creator in March 2026, it said that Agent Skills generally fall into two categories. The distinction matters because the two may need testing for different reasons. The tests in question are evals, which check that Claude does what the author expects for a given prompt.

| | Capability uplift skills | Encoded preference skills |
|---|---|---|
| Starting point | The base model can't do the task, or can't do it consistently | Claude can already do each piece of the workflow |
| What the skill adds | Techniques and patterns that produce better output than prompting alone | A sequence of steps that follows a team's process |
| Anthropic's examples | Its document creation skills | NDA review against set criteria; weekly updates drafted with data from various MCPs |
| Durability | May become less necessary as models improve | More durable |
| What evals show | When the skill has become less necessary | Whether the skill is faithful to the actual workflow |

The durability row has a practical consequence for capability uplift skills. Anthropic counts knowing when general model capabilities have outgrown a skill among the important uses of evals, and says this use applies mainly to that category. The signal appears when the base model starts passing the evals without the skill loaded. At that point the skill's techniques may have been incorporated into the model's default behavior. Such a skill is not broken; it is no longer necessary.

An encoded preference skill carries a different risk. According to Anthropic, it is only as valuable as its fidelity to the team's real workflow, and evals verify that fidelity.